# Review Notes on a Team Announcement About Dispatch

An admin on a Claude Team plan drafted a notice about the retirement of Dispatch, the Claude Cowork beta. Four lines needed correction.

**Draft: "Click Copy to project to save your data."**
Team, Enterprise, and Free plans, along with accounts under zero data retention or other compliance restrictions, get only "Download files." It writes a zip file to the Downloads folder and is offered on all plans, except that organizations with the HIPAA configuration applied can use neither option.

**Draft: "Recreate all your scheduled tasks."**
Only Dispatch tasks still on the computer stop when Dispatch turns off for the account. Those already moved to the cloud continue, so people should review their scheduled tasks first.

**Draft: "After the buttons go away, your files are gone."**
The files remain on the computer, though Claude Desktop can't copy or download them anymore. They sit in `local-agent-mode-sessions`, under `~/Library/Application Support/Claude` on macOS or `~/.config/Claude` on Linux; Windows users search for the folder name. The route inside is the account ID folder, the organization ID folder, then `agent`, where `memory` holds notes and folders starting with `local_ditto_` hold raw chat logs. People should copy these out, not move or delete them. The scheduled-task list usually isn't there.

**Draft: "Phone-to-computer tasks in Cowork need no setup."**
On Team and Enterprise plans, the organization needs Computer access (also called Remote control) turned on. A person starting a task in Claude Mobile then selects the computer under "Devices." It must be awake with Claude Desktop open, and Claude asks before using a folder.